**Checking the fine print before I pitch workload authorization grants to my team: release status, how to get in, data retention?**

Workload authorization grants (WAG), which let a Claude Managed Agents agent call an OAuth-protected MCP server as itself, are in beta on the Claude API and available only by request. Apply for your organization at https://claude.com/form/workload-authorization-grants. Requests carry this header:

```
anthropic-beta: managed-agents-2026-04-01
```

On retention, WAG is not eligible for zero data retention (ZDR). The one exception is self-hosted Managed Agents under Legacy ZDR. Sessions are stateful resources, and a session's transcript persists until you delete it.